**Before I spend an afternoon in the debugger, are there a few fast tests that tell me whether my Zoom Contact Center iOS setup basically works?**

There are three, listed as quick probes in the Contact Center iOS runbook of the partner-built Zoom plugin in anthropics/knowledge-work-plugins. First, check that the engagement context and status APIs return valid values. Second, run the start/end flow once end-to-end for your target channel and see that it works. Third, confirm that listener callbacks fire on switch and end events without stale state. The probes follow the runbook's five confirmation steps and come just ahead of its fast decision tree.